**My test asserts that a page of Claude cost data never holds more rows than `limit`. Is that a safe invariant?**

Not for every query. On `GET /v1/organizations/analytics/cost`, part of the beta Usage and Cost Analytics API, `limit` doesn't apply to the `cost_type` and `token_type` dimensions. Those two split each row into a row per cost type or a row per token type, so a request that groups by either can return a page with more than `limit` rows.

Grouping by `model`, `cost_type`, and `token_type` together, for instance, yields eight rows for each model. Relax the assertion for such requests, and avoid sizing buffers or tables from `limit` alone when either dimension appears in `group_by[]`.